To keep a podcast-production agent in check, its developer wrote a wrapper that sorts every action into "go", "stop" or "ask the producer". The wrapper has grown into a tangle of special cases.

Claude Managed Agents (beta) builds this control in as permission policies, which govern which tool calls can run. There are three types:

| Policy | What happens to a call |
| --- | --- |
| `auto` | The server determines whether to allow it, deny it, or ask you. |
| `always_ask` | It waits for your approval every time. |
| `always_allow` | It runs without a check. |

The wrapper's three-way sorting matches `auto`. A policy is written as an object such as `{"type": "auto"}` in the agent's `tools` configuration. For tools where the producer must see every call, `always_ask` is the right type, since `auto` can run a call without approval.